A product manager opens the model list in the PowerPoint add-in and cannot find a model she uses on Claude.ai. She files a help desk ticket calling it a bug.

A shorter list can be normal. Claude for M365, which includes Claude for PowerPoint, offers a curated subset of Claude models, the ones that work best for Office tasks, so it may show fewer than Claude.ai does. Her organization's model access settings apply too: a model appears only if her role permits it. The help desk should also check how the add-in connects. When it goes through Amazon Bedrock, Google Cloud Vertex AI, Microsoft Foundry or an LLM gateway, the available models come from that platform and the admin's configuration, and the Claude.ai model access settings are not what decides the list.